A game studio's build assistant keeps knowledge between runs, and an engineer wants a quick terminal inventory: each saved file with its size and a short fingerprint, plus folder names.

The assistant runs on Claude Managed Agents with a memory store, a persistent collection of small text files called memories (public beta). Listing a store can yield both memories and directory-like prefix entries, so the loop branches on each entry's `type`. In the Python SDK:

```python
for m in client.beta.memory_stores.memories.list(store.id, path_prefix="/"):
    if m.type == "memory":
        print(f"{m.path}  ({m.content_size_bytes} bytes, sha={m.content_sha256[:8]})")
    else:  # "memory_prefix"
        print(f"{m.path}/")
```

When `m.type` is `"memory"`, the code can read `m.path`, `m.content_size_bytes` and `m.content_sha256`; the first eight characters of the hash serve as the fingerprint. Otherwise the entry is a `"memory_prefix"`, which has only `m.path`, so the script prints it as a folder.